Two HIPAA situations affect whether Claude can browse from inside the Claude Desktop app during Claude Cowork. Where an organization has enabled HIPAA, an Owner has to switch the built-in browser on under Organization settings > Capabilities, or it remains off. Where the HIPAA configuration is applied to Claude Code (local mode) and Cowork (local mode), the built-in browser is unavailable and can't be enabled by any setting.